Four pieces of information describe an iOS or macOS app to Anthropic before it can authenticate to the Claude API without a key: a name, a workspace that pays for usage, the Apple Developer Team ID, and between 1 and 32 bundle IDs. Someone holding the admin role in the Claude Console organization enters them after choosing **Create app integration** on the App integrations page, found at `platform.claude.com/keys/app-integrations`. The result is an app integration for App Attest, which apps use through the beta Claude for Foundation Models Swift package.